**`SdkPluginConfig` (TypeScript Agent SDK)**

`SdkPluginConfig` is the configuration for loading plugins in the TypeScript Agent SDK. Its `type` must be `'local'`, because only local plugins are currently supported. The `path` string is required and points to the plugin directory, while `skipMcpDiscovery` is an optional boolean. The objects go in a `plugins` list.

```typescript
type SdkPluginConfig = {
  type: "local";
  path: string;
  skipMcpDiscovery?: boolean;
};

plugins: [
  { type: "local", path: "./my-plugin" },
  { type: "local", path: "/absolute/path/to/plugin" }
];
```